**Q: If we install Anthropic's On-Call Kit, Claude becomes the thing that detects outages and we can retire our alert rules, right?**

No. In the On-Call Kit, Claude is never the detector. Your existing alerting stays primary: alerts fire into channels, and page-worthy ones page humans directly.

Claude's role begins once something fires. It watches the alert channels, triages what comes in, and correlates across channels, because five alerts are often one incident.

A new service with no alerts yet is handled the same way in spirit. Claude drafts conservative starter rules, and a human installs them before launch.